Once real users rely on a Python client for Claude Managed Agents, look at its tool calls before picking a loop. A call that might wait for approval, or one that might run longer than 325 seconds, rules out the simple streaming loop as a foundation. That short example does not survive dropped streams or restarts, and it halts on a tool error. Clients in this position start from the reference custom tool loop, which needs Python 3.11 or later and `anthropic` 2.19.0 or later.